Halfway through his first Zoom bot build, a robotics hobbyist named Jun gets compiler errors saying `time_t` and `AudioType` are undefined, although his own code looks fine.

According to the Zoom plugin's Linux Meeting SDK guide, some headers in the Zoom Meeting SDK for Linux don't include their own dependencies, so include order matters. The guide suggests three things to try. One is adding standard library includes such as `<ctime>` and `<cstdint>` before the SDK headers:

```cpp
#include <ctime>
#include <cstdint>
#include "zoom_sdk.h"
```

Another is including related SDK headers in dependency order. The third is checking which header defines the missing type, which is how Jun can track down where `AudioType` comes from. These are general patterns, and specific methods and types may vary by SDK version.